# Troubleshooting Create Session on Amazon Bedrock (Claude Managed Agents, beta)

These entries cover `POST /anthropic/v1/sessions` and the session object that it returns.

## The request fails with a 400 error and includes `role_arn`

The optional `role_arn` parameter gives the IAM role in your account that the session runs as, with a limit of 2048 characters. Check two causes. First, the body may also contain `execution_identity`. `role_arn` is that field's older name and follows all of its rules, and a request that has both is rejected. Second, the value may be `""`. An empty string is not treated as an omitted field, so remove the key.

## The session was created, but the folder in a `sandbox_path` resource is not there

A `sandbox_path` resource only refers to a folder or file that the sandbox already holds. It mounts nothing, and the path is never checked for existence, so a successful response does not prove that the path is right. Compare the path with the sandbox's actual contents. Also confirm that the session's agent has the `read` tool enabled, which this resource type requires.

## `outcome_evaluations` is an empty list

This is expected. Outcomes are not supported on Amazon Bedrock, and the list stays empty unless the session already holds one.

## A memory store shows `access: "read_write"` although the request never asked for that

A returned `memory_store` resource has an `access` mode of `read_write` or `read_only`, and it is `read_write` when the request did not set it.

## A memory store entry has two IDs

The `id` that starts with `sesrsc_` identifies the resource in the session. The `memory_store_id` (`memstore_...`) identifies the store. The entry's `instructions` hold guidance for this attachment and are null if unset.